Marketing and creative work gained new partner listings in Claude Marketplace, the catalog of partner agents and products for Claude, in an expansion that Anthropic announced on November 4, 2026. Among the names added for that kind of work were AirOps, Runway, and Webflow. After the update, Anthropic counted over 25 partner agents and products in the Marketplace.